`tools/list`, `resources/list` and `prompts/list`, the list endpoints of the Model Context Protocol (MCP), are session-independent under SEP-2567 (created 2026-03-11). Their results MAY change over time, for example when a server deploys a new version or when a user's plan or granted scopes change. They MUST NOT vary per-connection or as a side effect of other requests on the connection. This re-scopes the earlier spec wording that results "MAY change over the lifetime of the connection."